Numbers Game – Square, the Claude marketplace plugin that books clients' Square sales into QuickBooks Online or Xero, has two stated requirements. The first is a Numbers Game account in which the Square connector has been switched on. The second is a Square account connected to a company. An accounting firm needs both in place to use the plugin, which is also listed under the name NumbersGame MCP Square.